**Is there anything built in that watches what my self-hosted agents are doing?**

*We run Claude Managed Agents on our own server. I can't read every session, but I'd like to hear about it when an agent goes off the rails.*

Yes, the feature is called risk detection. Once you turn it on for agents on your self-hosted Claude Managed Agents server, Claude reviews their sessions in a daily check. You get an alert when the check turns up high-risk behavior, and the server can also pause risky agents automatically if you enable that option. To get started, you choose which agents to cover and run a first check.